**Which words of the error are safe to depend on?**

A handler that searches a Claude API error for wording about a changed `system` prompt or `tools` list can stop working, since that explanatory sentence may be reworded. Only one part of the 400 error for an invalidated thinking block (on preserved-thinking models such as `claude-fable-5-2`) should be matched:

```text
The block is bound to a different conversation
```

Reading error text is normally discouraged, but here the structured fields don't help. No `error.details.error_code` comes with this error, and its type, `invalid_request_error`, is shared by all 400 errors. Look for the phrase in the `message` field.